**A standard comes back with sub-parts. Parent or child?**

Usually the child. In the k12-check-for-understanding skill (anthropics/k12-teacher-skills), Claude looks up a math standard through the Learning Commons Knowledge Graph call `find_standard_statement`. When the result includes `subStandards`, the skill treats the sub-part as usually the right anchor for the check. The reasoning is about scope: the skill produces a formative check of only 1–3 items, and a parent standard that spans several sub-parts is too broad for so few items to assess.